The Sheets permission for native Google charts widens what Claude for Google Workspace (beta) can reach. Without it, Google restricts the extension to the single Docs, Sheets, or Slides file it is opened in. If you or your admin grants it, Claude can read, change and delete any spreadsheet you can open, from all three apps. One other exception exists: the Google Drive MCP, a connection to Drive that is off by default, lets Claude see other files when you have it connected.